A greeting-card text generator keeps a hand-written table that maps each Claude model string to its throughput numbers, and the table goes stale. The Rate Limits API can do the lookup. Its organization endpoint, `/v1/organizations/rate_limits`, takes a `model` query parameter, which may be any model ID or alias, and returns only the entry containing that model. In Python, with an Admin API key in `ANTHROPIC_API_KEY`:

```python
import anthropic

client = anthropic.Anthropic()

for entry in client.organization.rate_limits.list(model="claude-opus-5-6"):
    for limit in entry.limits:
        print(f"{limit.type}: {limit.value}")
```

Any model that the organization has access to resolves to its rate limit group, the set of models sharing those limits. A string that belongs to no group gets a 404 error rather than an empty list, so the generator's startup code should handle that response.